**Reference sheet: the tools that Grain gives Claude**

Grain, a plugin that captures and transcribes meetings, names 21 tools on its Claude marketplace listing. A tool is a named operation that Claude can call once Grain has been added. The tools can be sorted by name into the groups below.

| Group | Tools |
|---|---|
| Listing and retrieving meetings | `list_meetings`, `list_attended_meetings`, `fetch_meeting`, `fetch_meeting_notes`, `fetch_meeting_transcript` |
| Search and retrieval | `search_persons`, `search_companies`, `search_meetings`, `search_recording_segments`, `citation_search`, `search`, `fetch` |
| Deals | `list_all_deals`, `list_open_deals`, `fetch_deal` |
| Coaching | `list_coaching_feedback`, `fetch_meeting_coaching_feedback` |
| Suggestions | `suggest_calendar_event`, `suggest_email_draft` |
| Other | `myself`, `list_workspace_users` |

Several names resemble one another and are easy to confuse. Grain offers both `list_meetings` and `list_attended_meetings`, and a meeting's notes and its transcript have separate fetch tools. The deal group likewise has two listing tools, `list_all_deals` and `list_open_deals`, next to the single retrieval tool `fetch_deal`. The general tools `search` and `fetch` sit beside more specific ones whose names refer to persons, companies, meetings, recording segments and citations.

Search and retrieval is the largest group, with seven tools, and the meeting group follows with five. Only two tool names begin with `suggest_`: one refers to a calendar event and the other to an email draft.